**Doesn't `--permission-mode dontAsk` mean Claude Code just approves everything without asking? That sounds dangerous in a pipeline.**

It works the other way around. In `dontAsk` mode, Claude Code denies any call that would otherwise prompt for permission. A deployment tool that is missing from the allowlist gets refused, and your pipeline job never sits waiting for someone to answer.

There is one more route besides the allowlist: `dontAsk` mode still runs a call that a PreToolUse hook approves. The AI-native SDLC playbook relies on this in production, where the MCP `release` tool is left off the allowlist and the hook's allow is the only way a release goes through.